**Anthropic Java SDK 2.26.0**

Version 2.26.0 of the Anthropic Java SDK came out on 2026-04-16 and made three API additions. It added the model claude-opus-4-7, it added token budgets, and it added user_profiles. The release arrived two days after 2.25.0, which had marked Sonnet and Opus 4 as deprecated.